A `url` entry in `strictKnownMarketplaces`, Claude Code's managed allowlist of plugin marketplace sources, allows a hosted `marketplace.json` file and requires one field, also named `url`. Authentication is configured under a different key. If the server needs authenticated access, set the `headers` field in that marketplace's `source` object under `extraKnownMarketplaces`.

```json
{ "source": "url", "url": "https://plugins.example.com/marketplace.json" }
```